After a security sign-off ended by itself, an admin at a sports equipment rental shop saved the same value again. The shop's tracking script was watching for a "first sign-off" event to close the item, and it never fired.

The script consumes `org_security_control_attestation_updated` activities from the Activity Feed in Claude Platform's Compliance API, which cover attestations on the Security posture page. Three `action` values describe a save. `attested` applies only to a control that had no attestation. `changed` is a new save with another value. `renewed` is a new save with the same value, so `status` equals `previous_status`. Saving the same value after a `lapsed` activity, which marks an automatic end, is recorded as `renewed`, not `attested`, so the script has to accept `renewed` too. On or before October 23, 2026 (UTC), a same-value save can also appear as `changed`.